Securing a renewal while dealing with any risk calls for numbers: usage stats and outcomes quantify the value delivered and justify the renewal. Prep also reviews the status of the account's champion, any open support tickets and the trend in engagement. If risk signals exist, they are raised directly and proactively, and a retention offer is kept ready in case it is needed. The partner-built Common Room plugin's call-prep skill lists this advice under the Renewal / Retention Call heading of its call-types guide.